The egress gateway of self-hosted Claude Managed Agents, named `cma-egress`, is a proxy placed between your sandboxes and the internet. You get it in the release archive, switched off until you enable it. Enabling it imposes two limits. First, the gateway becomes the sandboxes' only route to the internet. Second, it opens connections solely to the hosts that appear in the server's `egress.allowed_hostnames` setting.